**I summed `amount` from the Claude cost report and got a figure a hundred times my bill. What did I get wrong, and what should the query look like?**

The `amount` field in the Usage and Cost Analytics API's cost report is in cents, so a sum read as dollars comes out 100 times too high. To build a dollar profile, call the cost endpoint over the same date range as your read of `GET /v1/organizations/analytics/usage`, with three groupings:

```
GET /v1/organizations/analytics/cost
  group_by[]=model
  group_by[]=cost_type
  group_by[]=token_type
```

Then add up `amount` across the rows and divide by 100 to express the result in dollars.